**The life of a spend limit increase request in Claude Enterprise**

A spend limit increase request is a member's ask for a higher spending cap. It begins in claude.ai, when a Claude Enterprise member clicks **Request more usage**. The Spend Limits API can list, approve and deny these requests, but it has no way to create one.

Each request has a `status` of `pending`, `approved` or `denied`.

While `pending`, the request awaits an admin. It normally includes a live `spend_summary`, which shows the member's current effective spend limit and their spend so far in the period, so the admin has context for the decision. If the summary could not be computed, the field might be `null` even on a pending request.

The `approved` status covers three paths. An admin may have approved the request explicitly, another admin action may have raised the member's spend limit, or Anthropic support may have raised a limit on the organization's behalf. The `denied` status means that an admin declined. Once a request reaches either outcome, `spend_summary` is `null`.

Both outcomes are terminal, so a resolved request does not move to another status. Denial does not lock the member out, however. A member can hold at most one `pending` request, and only a pending one blocks the next, which means that a denied member may ask again immediately. An admin also remains free to raise that member's limit directly at any time.

Anthropic emails the member on approval or denial by default. An organization whose own system delivers the news can pass `suppress_notification: true` on the approve or deny call to stop that email.